# Worked Example: From Silent Attendee to Panelist in a Zoom Webinar

This example follows one attendee through a webinar embedded with the Zoom Meeting SDK for Web, using the calls shown in the webinars reference of the Zoom plugin in Anthropic's knowledge-work-plugins repository.

On arrival, the attendee can see video and hear audio. Sending video is blocked, and so is self-unmuting, which needs a promotion. Chat to panelists or everyone works only if it is enabled, while Q&A and hand raising are open to attendees.

The attendee starts with a written question. The second argument, `false`, makes it public.

```javascript
const qaClient = client.getQAClient();
const isQAEnabled = qaClient.isQAEnabled();
await qaClient.askQuestion('What is the pricing?', false);
```

Apps listening for `question-created` learn of the new question. A panelist or the host, the only roles that may answer, calls `qaClient.answerQuestion(questionId, 'The pricing is...')`, and the reply arrives through `answer-created`. The full list comes from `qaClient.getAllQuestions()`.

Wanting to follow up aloud, the attendee raises a hand.

```javascript
client.raiseHand();
const myself = client.getCurrentUser();
console.log('Hand raised:', myself.bRaiseHand);
```

A `user-updated` listener sees the change as `payload.bRaiseHand`, and `client.lowerHand()` reverses it. An iOS attendee would call `raiseHand()` and `lowerHand()` on `meetingService.getWebinarController()`.

Only the host can act next, through the webinar client. A temporary unmute covers a short spoken question, while promotion to panelist allows both video and audio.

```javascript
const webinarClient = client.getWebinarClient();

await webinarClient.allowAttendeeTalk(userId);
await webinarClient.disallowAttendeeTalk(userId);

await webinarClient.promoteAttendee(userId);
await webinarClient.demoteAttendee(userId);
```